**A successful batch result that doesn't fit the schema**

Rarely, a Claude Message Batch request that uses structured outputs comes back as `succeeded` while its content does not match the schema you provided. The result type alone therefore doesn't confirm that the output is ready to parse. Before an application consumes the result, it should inspect one more value, which on models later than Claude 5.5 can signal the mismatch: the message's stop reason.